# Worked example: one tool call through a Ruby MCP client

Suppose a Ruby client built with the `mcp` gem and the Anthropic Ruby SDK has sent a question to Claude, along with the tools of a connected Model Context Protocol (MCP) server. Claude's response contains a sentence of text and one tool request.

**Step 1: sort the blocks.** The sentence arrives as an `Anthropic::Models::TextBlock`, and its `text` is saved for the final output. The request arrives as an `Anthropic::Models::ToolUseBlock` with an `id`, a `name` and an `input`; call it `tool_use`. A response without any such block would end the work, and the joined text would be returned.

**Step 2: run the tool.** With `@mcp_client` as the connected `MCP::Client`, the name and input go straight to the server:

```ruby
result = @mcp_client.call_tool(name: tool_use.name, arguments: tool_use.input)
is_error = result.dig("result", "isError") == true
tool_result_content = result.dig("result", "content")
```

Both the error flag and the output sit under the `"result"` key.

**Step 3: reduce the output to text.** An MCP result's `content` is a list of block types. If this tool returned two text items and one item with no `"text"` key, the code below would join the two strings with a newline and drop the third item. Content that is not an array is converted with `to_s`.

```ruby
result_text = if tool_result_content.is_a?(Array)
  tool_result_content.filter_map { |content_item| content_item["text"] }.join("\n")
else
  tool_result_content.to_s
end
```

**Step 4: build the answer for Claude.** The `tool_use_id` field repeats the request's `id`, and `is_error` passes along the MCP `isError` flag:

```ruby
{ type: "tool_result", tool_use_id: tool_use.id, content: result_text, is_error: is_error }
```